In a monorepo, Lucia starts Claude Code from `apps/mobile` and selects the team's custom reply format named Review. The instructions that apply aren't the ones she read at the repository root, and she suspects a bug.

This is how Claude Code resolves project output styles, the Markdown files that set Claude's role, tone, and response format. It loads them from every `.claude/output-styles/` directory between the working directory and the repository root. When more than one of these nested directories defines a style with the same name, Claude Code uses the one closest to the working directory.

Her repository has both of these files:

```text
.claude/output-styles/Review.md
apps/mobile/.claude/output-styles/Review.md
```

From `apps/mobile`, the second file is closer, so it wins. Differently named styles at the root are still loaded, because that directory lies on the path.